**Q: I've started using Claude Code cloud sessions and I'm setting up my first routine. Can I choose how hard the model works on it? Also, is the setup script box just plain text?**

Claude Code 2.1.312 addressed both points for cloud sessions. The model picker now includes an effort level when you create or edit a routine that runs in the cloud, so you choose the effort in the same place as the model. The setup script box in cloud environment settings gained a Bash editor. It shows colors and line numbers, and it has a Copy button.